# Which model and which system prompt: rules from Claude Code 2.1.330

A Claude Code session has a model of its own, but other models can be named elsewhere: in a skill, in a prompt hook, or through a fallback. Version 2.1.330, dated November 20, 2026, revised how far each of those choices reaches.

## Skills with a `model` setting

A skill can carry a `model` setting. The release limited its effect when Claude runs such a skill: subagents, forks, compaction and `/recap` stay on the session's model. Skills marked `context: fork` were excluded from this change.

## Subagent fallbacks

A subagent's model fallback was changed to carry over to work started afterward. When a subagent has fallen back to another model and then starts a fork, or an agent that has no model set, that fork or agent runs on the fallback too. The agents that those in turn start use the subagent's Bedrock region.

## Prompt hooks

Prompt hooks have a `model` field. In 2.1.330 that field began accepting aliases, which are short names such as `haiku` or `sonnet`.

## Unrecognized model names

Claude Code has a full system prompt and a shorter one, and model names it doesn't recognize get the shorter one. The release extended that rule to unrecognized names that contain "sonnet" or "haiku". Having one of those words in a name therefore does not earn the full prompt. To give the full prompt to every model, set an environment variable:

```bash
CLAUDE_CODE_SIMPLE_SYSTEM_PROMPT=0 claude
```